A media buyer at a small agency has a new client, a bicycle accessories brand, that sent over product photos, a short clip, a set of images meant to be shown in sequence, and some plain copy. He wonders whether one tool inside Claude can turn all of these into Reddit advertising, along with the structure that holds the ads.

According to Markifact's listing for the Reddit Ads by Markifact plugin in the Claude marketplace, it can. The listing says that Markifact's Reddit Ads MCP, the component that does the work on Reddit Ads, builds campaigns and ad groups as well as four kinds of ad: image, video, carousel and text. The photos suit image ads, the clip a video ad, the sequence a carousel, and the copy a text ad.

One condition applies throughout: each change, including every campaign, ad group or ad being built, waits for the buyer's approval.